**My lead put "add Claude token counting" on the sprint board with no explanation. What would a team realistically use it for?**

Three jobs fit it, and each one needs a request's size before the request is sent. The first is staying ahead of rate limits and costs: you see how many input tokens a message holds and can plan usage proactively. The second is model routing, where the count helps you decide which Claude model should receive a given request. The third is fitting a prompt to a specific length, by counting, adjusting and counting again.

All three use the `messages/count_tokens` method on Claude Platform. Its result is an estimate that can differ from actual usage by a small amount, so ask your lead which of the three is the goal and leave a little margin.